**Client rules for `requestState` in MCP SEP-2322**

`requestState` is opaque to clients under Model Context Protocol proposal SEP-2322 (created 2026-02-03, Final). If an `InputRequiredResult` (the server's incomplete response) contains it, the client MUST echo the exact value when retrying the original request and MUST NOT inspect, parse, modify or make assumptions about its contents. If the result lacks the field, the client MUST NOT include one. After receiving the value `"foo"`, a client retries like this:

```json
{
  "jsonrpc": "2.0",
  "id": 3,
  "method": "tools/call",
  "params": {
    "name": "get_weather",
    "arguments": {
      "location": "New York"
    },
    "inputResponses": {
      "github_login": {
        "action": "accept",
        "content": {
          "name": "octocat"
        }
      }
    },
    "requestState": "foo"
  }
}
```